A senior attorney preparing a lunchtime lesson for new hires wants examples of what typically goes missing when contracts describe how information about people is handled.

The /review-contract skill in Anthropic's legal plugin (knowledge-work-plugins repository) lists five common data protection issues. The first is no Data Processing Agreement/Addendum (DPA) when personal data is being processed. The second is blanket authorization for sub-processors without notification. The third is a breach notification timeline longer than regulatory requirements. The fourth is no cross-border transfer protections when data moves internationally, and the fifth is inadequate data deletion provisions. The skill treats the first one seriously: "No DPA offered when personal data is processed" appears among its examples of RED deviations, the tier that calls for escalation. The skill assists with legal workflows and does not provide legal advice.